Plant systems record time differently, some in local time, some in UTC and some with no zone at all, so a correlation between two of them is only usable once their clocks are aligned. When alignment cannot be verified, one Claude for Manufacturing skill declines to correlate and reports the conclusions that hold up regardless. Checking the clocks comes first in its workflow, as part of gathering the window of evidence around the event. The skill with this instruction is root-cause-capa.